**Decision Guide: Which Format Does a Small Business Plugin Document Get?**

These questions follow the rules that `small-business/shared/document-format.md` sets for Claude in Anthropic's Small Business plugin. An HTML artifact is a styled page shown in the conversation; a "real file" is an actual document, such as a .docx.

**Is the output one the preference deliberately leaves alone?** Three are excluded. The `contract-review` redline DOCX is a lawyer markup format the owner explicitly asks for. The `report-builder`/`report-pack` XLSX is a working data appendix rather than a stylistic choice. In `grant-rfp-writer`, funder portals dictate the submission format. For these, the preference plays no part.

**Does a mechanism require a real file?** Two cases qualify: e-signature routing through DocuSign, which needs an actual document to attach, and a destination that only accepts a file, such as a job board's upload field or a funder portal's submission format. The file is produced even under an HTML-only preference, and Claude is to give the owner the reason plainly, once. The governing principle reads: "preference decides the courtesy copy; a genuine external requirement is never optional."

**Is a preference stored?** If the owner chose a specific format, it is followed. If the owner chose "whichever fits the moment," that counts as no preference, and the result is a house-style HTML artifact and nothing else.

**Is it unset?** The default is again the HTML artifact. Claude is told to ask once, briefly: "Quick one — want this as a page here, a Word doc, a Notion or Canva page, or does it depend?" The answer is stored as the `Output preference` line in the `## Business context` block so the question is never repeated. An owner who is mid-task and would rather answer later still gets the document, as an HTML artifact for that run.